The pair `start_block_index` and `end_block_index` marks a slice of a `search_result` block's `content` array in Claude Messages API citations. The start is 0-based and included, the end is excluded, and `cited_text` holds exactly the text in between. This citation covers the second block alone:

```json
{
  "type": "search_result_location",
  "cited_text": "Rate Limits: The API allows 1000 requests per hour per key.",
  "source": "https://docs.company.com/api-guide",
  "title": "API Documentation",
  "search_result_index": 0,
  "start_block_index": 1,
  "end_block_index": 2
}
```

The end value is always greater than the start value.